Which API version a client sends by default is one of the things that an upgrade to Anthropic's new major releases determines. According to Anthropic's changelog, the default is 2026-10-21 in the major versions released together with that API version. The tools with this default are the new majors of the client SDKs for Python, TypeScript, C#, Go, Java, PHP and Ruby, plus the new major of the ant command-line interface, ant CLI 2.0.0.